AI Producer by OpusClip is a Claude marketplace connector for editing videos with AI, and its listing names the tools it provides. Among them are `build_captions`, `enhance_voice`, `find_broll`, `frame_speaker`, `get_transcript` and `get_editing_preset`. The listing gives these tools by name only, without describing their parameters.